A museum offers a free audio guide whose narration Claude generates, and visitors never type anything to the model. While enrolling in Enterprise Frontier Safeguards (EFS), in beta on Claude Platform, the developer is tempted to label the organization internal because nobody pays or prompts.

Before the terms are accepted, the Verification Portal can ask how the company uses its organization and any linked ones, and whether each processes protected health information (PHI). **Internal use** means that only the company's own team uses Claude, with coding help as a typical case. **Customer use** applies when people outside the business use the product or service, and it still applies if the product is free or end users cannot prompt the model. Visitors are outsiders using the museum's service, so the audio guide counts as **Customer use**.